**Q: I've heard that with Claude tool use in C# I have to hand-write the loop that executes tools. Is that really the only way?**

No. Anthropic's official C# SDK for the Claude API includes `BetaToolRunner`, a helper that runs the tool execution loop automatically, so you don't have to code that loop yourself. It is a beta feature, as its name signals. You'll find it in the `Anthropic.Helpers.Beta` namespace, which also holds the SDK's other beta helper utilities:

```csharp
using Anthropic.Helpers.Beta;
```

Tool use itself is supported through the Messages API. `BetaToolRunner` is the piece to reach for when you want the SDK to drive the loop for you.